**Q: What does "configuration gating" require in Claude Security's attack surface analysis, and what happens if my component has no on/off setting?**

Configuration gating is one of four reachability axes in the Default Attack Surface Reduction stage of Anthropic's Claude Security plugin for Claude Code. It runs from reachable in the default configuration, to reachable only behind an explicit opt-in, to compiled out.

Reachability must track explicit configuration intent in both directions. Code that is not explicitly enabled must not be reachable, and the enablement check must run before any parsing of attacker input. Code that the shipped default configuration turns on, but that default functionality does not use, should move behind an explicit opt-in. When the component has no configuration option to gate it, adding one that defaults to off is part of the fix.